**Searched a Security posture activity top to bottom and there's no `type_uid`. Which field do I copy it from?**

None: your pipeline computes it. For every Security posture activity from Claude's Compliance API, the OCSF (Open Cybersecurity Schema Framework) 1.6.0 mapping defines `type_uid` as `class_uid * 100 + activity_id`. Attestation activities (`org_security_control_attestation_updated`) use class `3004`, so in Python:

```python
type_uid = 3004 * 100 + activity_id
```

An `attested` action (`activity_id` `1`) gives `300401`. Both `changed` and `renewed` (`3`) give `300403`, `cleared` (`4`) gives `300404`, and `lapsed` (`11`) gives `300411`. Any other action (`99`) gives `300499`. The activity's own `type` field goes elsewhere, to `metadata.event_code`.